**Four prompt-writing techniques taught on Claude Academy**

Writing clearly and directly, being specific, structuring a prompt with XML tags, and providing examples are four techniques that a developer working with the Claude API can study in separate lessons. On Claude Academy they are grouped together, in that order, between the modules on prompt evaluation and tool use. The group is the "Prompt engineering techniques" module of the course "Building with the Claude API".